**Reading the result after archiving a service account**

To see when a Claude API service account was archived, read `archived_at` in the HTTP 200 response, which also carries `archived_by_actor_id`. The example body has matching pairs for creation (`created_at`, `created_by_actor_id`) and updates (`updated_at`, `updated_by_actor_id`). It identifies the account through `id` (such as `svac_01SDCCSbTxrXDpWc1phhtcfK`), `name` (such as `ci-deploy-bot`), `description`, `organization_role` (such as `admin`) and `type`, shown as `service_account`. These fields belong to the `BetaServiceAccount` object that the beta Archive Service Account endpoint returns.